**Q: When I create a plugin through the Claude Plugins API, where does it end up? Can I aim it at the marketplace we sync from our repo?**

Not at that one. On Create Plugin (`POST /v1/organizations/plugins`, Claude Enterprise organizations only), the optional `marketplace_id` form field takes an ID prefixed `marketplace_`, and it has to identify an organization-owned `manual` marketplace. A `manual` marketplace is one whose Plugins are uploaded rather than synchronized from a repository.

If you leave `marketplace_id` out, the Plugin is placed in the organization's library marketplace. That is also an organization-owned `manual` marketplace, and it is created on first use, so you do not need to set it up beforehand.